**Q: I budgeted for the roughly 30 percent tokenizer increase, but my long chats on Claude Haiku 5.5 use even more input tokens. I thought only the last turn's thinking stayed in context?**

That was how Claude Haiku 4.5 worked: it retained just the latest turn's thinking blocks. Claude Haiku 5.5 holds on to the thinking blocks from every earlier assistant turn, and all of them count as input tokens. So multi-turn conversations grow for two reasons, the newer tokenizer and the retained thinking, which explains why your estimate came up short. If you don't need the older reasoning in context, use thinking block clearing, the feature that removes older thinking blocks from the conversation.